`state/ledger.jsonl` is the ledger of the openshell-policy quickstart in anthropics/claude-quickstarts, which holds Claude Managed Agents sandboxes to a signed limit on network access. The ledger and `make status` show every decision, grant, promotion, shrink and stop. Next to it, `state/denied/` holds the connections that NVIDIA OpenShell refused, up to 5 MB a session. These files do not record tool calls. Those are in the session's own event stream, which joins to the files by session id.